Planning season has arrived for a product manager at a scheduling-software startup, and her director keeps asking what evidence supports the features she wants to build next. She has to write a roadmap and a PRD, or product requirements document, and she wants both to rest on what customers have said. The Claude marketplace listing for Unwrap, a plugin for searching and analyzing customer feedback, names this use directly. It says users can use their customers' feedback to build data-backed roadmaps, PRDs and more. The listing also says Unwrap pulls in feedback themes and anecdotes and analyzes trends with issues over time, which is the material she would draw on for those documents. She can add the plugin through the "Add to Claude" link at claude.com/marketplace/plugins/unwrap.